Employees at a textile mill sign in through a login server that the public internet can't reach. The engineer wants to add the loom-scheduling tool to claude.ai and suspects the usual steps won't fit.

For a Claude Enterprise MCP tunnel, find the case before adding the connector whenever the OAuth authorization server is inside your network or its source-IP allowlist blocks Anthropic. The case depends on whether that server has a route on the tunnel and whether split metadata is published:

- **No route:** set up OAuth sign-in instead of the standard connector steps.
- **Route, no split metadata:** set the Tunnel OAuth configuration instead.
- **Route and split metadata:** use the standard steps, after confirming that `authorization_servers` in the MCP server's `/.well-known/oauth-protected-resource` lists that route's hostname. If it doesn't, edit that document, or sign-in can fail.